**Who handles security around MCP transports**

Two groups in the Model Context Protocol (MCP) community divide transport security questions. Certificate handling, TLS and mTLS count as transport wire security, which the Transports Working Group owns. On non-HTTP transports such as stdio, the HTTP authorization specification is not applicable, and questions arise about process isolation, the handling of secrets and unauthenticated surface area. Those questions are called transport-adjacent security, and they sit with the MCP Security Interest Group.